Five planning tasks on TrueGradient data each have their own Claude skill. Measuring accuracy and bias belongs to `truegradient-forecast-accuracy`, and comparing two forecast families to `truegradient-forecast-change`. Retrieving a forecast or actual sales goes to `truegradient-forecast-lookup`, while ranking by forecast risk goes to `truegradient-forecast-risk`. Stock, coverage and reorder questions fall to `truegradient-supply-inventory`. Together these skills make up the TrueGradient Planning Analysis plugin.